**Where the Standard Contractual Clauses sit in Anthropic's commercial terms**

A customer of a commercial product such as the Claude API or Claude for Work who looks for Standard Contractual Clauses (SCCs) finds them already part of Anthropic's Commercial Terms of Service. They arrive automatically, carried by a document that the Commercial Terms incorporate. That document is Anthropic's Data Processing Addendum, abbreviated DPA. Use of Claude through a third-party platform or service provider is different, because it falls under the third-party platform's own terms of service.